When a tool call issued by Claude-written code needs more than about 4 minutes, a running result isn't an option in the Claude Messages API. Reply before the time runs out with a single final result saying that the work is ongoing, and let Claude collect the output through a later call, such as one to a status-reporting tool. Shorter work gets its one final result at completion. The roughly 4-minute wait applies to programmatic tool calling.